# The MCP Inspector in the Python MCP SDK

An MCP server is a program that exposes capabilities such as tools, resources and prompts over the Model Context Protocol (MCP), so that Claude or another application can use them. While the server is still being written, its author needs a way to exercise those capabilities without connecting it to a full application. The Python MCP SDK covers this need with the MCP Inspector, a built-in tool that runs in the browser and lets a developer debug and test the server in real time.

## What the interface shows

In version 1 of the Inspector, connecting to a server brings up a navigation bar. It has sections for Resources, Prompts, Tools and the server's other capabilities. The `mcp dev` command now launches version 2, in which several controls have changed, so this layout describes the earlier release.

Most debugging time goes into the Tools section. Picking a tool from the list displays its details along with input fields for a test run. A tool named `read_doc_contents`, for instance, appears with a `doc_id` field in which the developer types the ID of a document.

## Where it fits in development

Work with the Inspector follows a loop of four activities: change the server code, try individual tools with various inputs, confirm that tools interact as expected, and debug whatever fails. None of these steps calls for a full application setup. Problems surface early, and the server's behavior is verified before it is integrated with Claude or other applications, which is where the time saving comes from.